A user who wants Claude to stop using and creating memories for a while, yet not lose what is saved, has a non-destructive choice. Everything already stored stays in place, sensitive topics included where those were turned on. Two consequences matter: chats from the break never get added to memory afterwards, and resuming leaves memory and sensitive topics memory both on. The option appears after clicking the Generate memory from chats toggle in Claude's Settings and is called Pause memory.